**When the CLI worker is not enough inside the sandbox**

Suppose a self-hosted Claude Managed Agents (beta) deployment gives each session its own sandbox, and the image uses this entrypoint:

```dockerfile
ENTRYPOINT ["ant", "beta:worker", "run"]
```

Once the sandbox must serve custom tools, or sync memory with non-default settings, that line has to be replaced by a program written with the SDK. The program creates an `EnvironmentWorker` and handles the session through `handle_item()`, which TypeScript names `handleItem()` and Go names `HandleItem()`.